**Q: I'm in-house, and I believe vendor-ai-review won't ask me about matters unless matter workspaces are switched on. True?**

True. The vendor-ai-review skill in the ai-governance-legal plugin of anthropics/claude-for-legal checks `## Matter workspaces` in the practice-level CLAUDE.md. If `Enabled` is `✗`, the default for in-house users, it uses practice-level context. When workspaces are enabled with no active matter, it asks you to run `/ai-governance-legal:matter-workspace switch <slug>` or say `practice-level`. With an active matter, Claude is told to load that matter's `matter.md` for context and overrides and to write outputs here:

```
~/.claude/plugins/config/claude-for-legal/ai-governance-legal/matters/<matter-slug>/
```

The skill also tells Claude never to read another matter's files unless `Cross-matter context` is `on`.